Compacting older messages and starting a new session are the two options that Anthropic's guide "Building always-on agents" gives for a session that has become too long. A session is the transcript of messages and tool calls that an always-on agent's runs work inside, and compaction turns the older transcript into a summary. The guide warns that both approaches lose detail. Anything that needs to persist should therefore be saved to the agent's memory along the way.